**Upgrade audit: assumptions to check before leaving Claude 5.5 or earlier**

Structured outputs is the Claude API feature that holds a response, or the input of a tool marked `strict: true`, to a JSON schema. The feature behaves one way on an older group of models and another way on later ones, so code that was tuned on the older group deserves a review before its model changes.

**1. Confirm which group the current model is in.** The older group is Claude Mythos Preview plus every model whose version number is 5.5 or lower. Claude Haiku 5.5 and Claude Fable 5.2 both belong to it. The two groups differ in four areas: responses, schema rules, complexity limits and schema caching.

**2. Search schemas for keywords outside JSON Schema.** OpenAPI's `nullable` is the typical case:

```json
{ "type": "string", "nullable": true }
```

Claude 5.5 and earlier models accept most nonstandard keywords, which means such a schema may have run without complaint. Later models answer with an error, so remove these keywords first.

**3. Review the stop reason handling.** The `stop_reason` value says why a response ended. Models at version 5.5 or lower never return `schema_enforcement_failed`. An application that has only run on Claude Haiku 5.5 has therefore never received that value, and any branch written for it has not been exercised by real traffic.

**4. Recheck streaming code.** On Claude 5.5 and earlier, structured outputs arrive in smaller pieces than they do on later models. A progress display or buffer that was tuned to the older piece size should be tested again on the new model.